**Who sends Claude request spans to the observability platform?**

When a span for a Claude request appears in an observability platform, it arrived there from the developer's own application. The span, a record of one operation, was first emitted in that application by the Anthropic SDK. The component that then carried it out to the platform was the application's OpenTelemetry exporter. An application that wants SDK spans in its platform therefore relies on its own exporter to send them.